# Design note: three pieces of text in a Claude plugin and who reads them

A Claude plugin, the folder that packages skills, MCP connectors, commands, and agents for people to add together, contains three pieces of writing with different readers. Each one should be drafted for its reader.

**The `name` in `plugin.json` is for people installing the plugin.** They install by it and refer to the plugin by it, so treat it as permanent and never change it after release. The form is lowercase words with hyphens between them, and the words should be specific to your product. For an expense product, `expense-reports` fits.

**The `description` in a skill's `SKILL.md` frontmatter is for Claude.** A skill is a set of instructions for a task, and Claude uses this line to decide when to load it. A label such as "Expense helper" says nothing about the moment the skill applies. List the situations a user would be in instead:

```markdown
---
name: file-expense
description: File an expense report. Use when the user mentions a receipt, reimbursement, or expense, or asks to submit spending for approval.
---
```

**`README.md` is for people browsing Anthropic's directory.** The directory shows the file as the description on the plugin's listing. It should tell a visitor what the plugin does, how to use it, and what data it sends. For the data point, the expense plugin's README can say: "The plugin sends receipt details and report fields to your Example Corp account through mcp.example.com. It stores nothing itself."